A product manager ships a prompt edit on Friday, finds that her assistant's answers got worse, and needs a way to go back. Claude Managed Agents (beta) saves every change to an agent as its own version, and new sessions can be pointed back to a previous one. Carl Johnson, a sales development leader at Anthropic, wrote on September 30, 2026 that this versioning makes iteration less expensive, and he counted it among the reasons Anthropic chose the platform for its buying agent, a Claude-powered chat for prospective customers. His team was on v7 about a week into internal testing and kept shipping prompt changes weekly after launch. When needed, he said, they could easily point new sessions back to an earlier version.